**`ai-governance-legal`: inventory, triage, assessment and vendor review**

`ai-governance-legal` is a plugin in Anthropic's Claude for Legal repository. Four of its commands are:

- `/ai-governance-legal:ai-inventory` keeps an EU AI Act per-system inventory, tracking each system's role and risk tier.
- `/ai-governance-legal:use-case-triage` classifies an AI use case as approved, conditional, or no.
- `/ai-governance-legal:aia-generation` runs an AI impact assessment in house format.
- `/ai-governance-legal:vendor-ai-review` reviews vendor AI terms against governance positions.

Outputs from the plugin are drafts for attorney review.